A university's research computing group wrote a Claude Code plugin hook that takes one tool out of the pool and adds one of their own. A graduate student's plugin lists the removed tool again. Which side wins?

The organization's. Claude Code's sec-default mod, which guards an organization's settings from plugins a person installs, hooks `tool.list`, the event that decides the tools the model and agents get. A tool that a hook of the organization's tiers (`prepend` or `append`) added is listed as those tiers listed it. A tool such a hook removed stays removed, whatever the student's plugin lists and whichever order the hooks ran in.

There is one limit. If the group seats its plugin ahead of sec-default, that plugin runs outside the mod, and sec-default holds no tool that plugin adds.